**Q: Claude Code self-hosted runner exits at start: the Agent Proxy `refused the connection (HTTP 403)`. Another time it said 503. Same problem?**

They have different causes. For `refused the connection (HTTP 403)`, first find out whether a device sitting in front of the self-hosted Agent Proxy refused the runner. If no such device did, contact your Anthropic account team, since your organization's compliance settings may not allow the proxy. For `refused the connection (HTTP 503)`, look at the same causes you would check for the `proxy unavailable` error that appears on requests through the Agent Proxy. In both cases the runner exits at start, so read the status code to choose the path.